**Q: What does one extra dollar per attempt buy if I loosen the output cap on a Claude Opus 5.5 coding agent?**

About 18 points of solve rate, in Anthropic's internal repository-task benchmark. On September 19, 2026, Claude Opus 5.5 ran at `medium`, its default effort. At a 16,384-token output cap it solved 57.6% of tasks for $3 USD per attempt; at 64,000 tokens it solved 75.6% for $4 USD, both at list prices.

At 128,000 tokens it solved 68.9%, but don't read that as a penalty for a larger cap. No attempt was cut off at 64,000 or at 128,000, so the cap doesn't explain the difference, and each of those two figures comes from a single run.